A property manager hesitates to try a tenant-email drafting tool until he knows he can bound its monthly cost. The tool's developer considers adding a budget box to her own signup form.

Anthropic's approval page already asks for this. With Linked billing, in beta on the Claude API, the customer's Claude organization pays for the app's usage, and the approval includes a screen titled **Set a monthly spend limit**. There the customer enters the app's spend cap, the most it can bill them each month, in whole US dollars. The amount field begins empty, so the manager types the figure himself, 150 for example. A customer who prefers not to enter one has to click **Continue without a limit** and then confirm that choice.